Before a release, QA on an airline crew-rostering system notices that the corporate gateway no longer recognizes the Java service's calls to Claude. The gateway identifies callers by `X-Api-Key`, and its owners say they cannot change it this quarter.

The cause is the SDK upgrade. In the Anthropic Java SDK release for Claude API version `2026-10-21`, `apiKey` on the `AnthropicOkHttpClient` builder produces `Authorization: Bearer <key>`, as do `ANTHROPIC_API_KEY` and the `anthropic.apiKey` system property. To get the old header, drop the `apiKey` call and write the header directly with `putHeader`:

```java
AnthropicClient client = AnthropicOkHttpClient.builder()
    .putHeader("X-Api-Key", apiKey)
    .build();
```

`putHeader` replaces the `apiKey` call here and is not an addition to it. The Claude API takes a key in either header, so nothing else is required on that side. Once the gateway can read `Authorization`, the plain `apiKey` call works again.